While cleaning up the HTTP layer of a recipe-scaling app, a developer finds a helper that attaches `code-execution-2025-05-22` to every request in which Claude runs calculations. Nobody remembers why it is there, and he wonders whether to carry it into the refreshed integration.

That string is the beta header for the legacy version of the Claude API's code execution tool, the feature that lets Claude run code in a sandboxed container. It belongs with the Python-only tool type `code_execution_20250522`. The current versions, `code_execution_20250825` and later, need no beta header at all.

Once his requests declare a current version, he can drop the helper for this tool. The entry in the request's `tools` array is enough:

```json
{"type": "code_execution_20260521", "name": "code_execution"}
```

The same holds for `code_execution_20250825` and `code_execution_20260120`.